A bookkeeper who also handles marketing for her sister's bakery wants to see one complete run, from a plan to posts on a schedule, before she tries it herself. She also wants to know which subscription levels such a run assumes.

The canva-creator skill in Anthropic's small-business plugin, kept in the GitHub repository anthropics/knowledge-work-plugins, includes a worked example titled "Retail Boutique Brief → Campaign". It follows a sample business, Bloom & Thread, a women's clothing boutique in Charleston SC, as an owner-approved content brief becomes a social campaign scheduled in HubSpot. The example assumes Canva Teams, not Enterprise, and HubSpot Marketing Hub Professional. She can compare those two tiers with the bakery's accounts and read the example file at `small-business/skills/canva-creator/reference/examples/boutique-brief-campaign.md`.